**Q: I want an alert whenever someone edits a Claude Tag channel's settings in Slack. A newer `updated_at` proves a setting was changed, so I can trigger on that, can't I?**

It doesn't prove that. In the Anthropic Terraform provider's `anthropic_beta_claude_tag_slack_channels` data source, `updated_at` is the time Claude Tag's record of the channel last changed. It moves on every change to a setting, but it can also move when something changes that no response holds. A later value therefore tells you to read the channel again; it does not tell you that a setting changed.

There is a gap in the other direction as well: attaching or detaching a Bundle does not by itself move `updated_at`.